**Questions and answers: why do Claude Desktop 3P users still have a feature that was turned off?**

These answers cover organizations that use the Enterprise Admin Console, where a permission policy gives one group its own settings and policies rank in the order shown on the page.

*I turned a feature off on the **Connectors** page. Why does one group still have it?*
That group's policy keeps it on. Most settings come from a user's highest-ranked policy that sets them, and the organization-wide value is used only when no policy does. On **Connectors** or **Capabilities**, click **Turn off for everyone** under the switch and then **Save changes** to include such groups.

*Why is there no such button under the Code switch?*
Switches under **Allowed surfaces** don't have it. Change the group's policy instead.

*I changed one policy, and a user still has the feature. What else should I check?*
See whether the user is in another group. A higher-ranked policy that sets the same setting takes precedence for most settings.

*We turned off the switch that set `coworkTabEnabled`. Why do members have tasks?*
The **Unified Claude** switch replaces that switch, which the console no longer shows, along with **Chat** and **Advanced file analysis**. Unified Claude combines chats and longer tasks. If you haven't saved the new switch and Chat or tasks were on, members on current versions of Claude Desktop get Unified Claude with tasks, even with that earlier switch off.

*We only ever allowed Code. Will chats appear?*
No. If only Code was on, with chats and tasks turned off, and the **Unified Claude** switch hasn't been saved, members keep only Code. The console holds Unified Claude off with no end date, and you don't need to act.